**Updating a published plugin instead of delisting it**

Updating a published plugin is how a developer changes what Anthropic's directory lists without removing the listing. Merge to the tracked branch, which is the GitHub branch the directory checks for new versions, and the directory picks up the commit and checks it. If the submission follows a tag, change the tag to release a new version. The last published version stays listed until a new one is published. **Delist plugin** in the developer portal is for removal.